Three developers at a nonprofit want parallel help from Claude Code, and each assumes it takes a full coordinated group. Agent teams, the experimental feature in which a lead session directs teammates that message each other, add coordination overhead and use significantly more tokens than a single session. A lighter option suits each developer.

Ingrid needs a few library claims verified while she keeps coding. **Subagents** fit: they are helper agents spawned for research or verification within her session, and are better for tasks that don't need inter-agent coordination.

Mateo already runs two sessions and has been copying notes between them by hand. **Cross-session messaging** lets Claude pass findings between the sessions he runs himself.

Bao wants to drive several sessions personally, on unrelated work. **Git worktrees** let him run multiple Claude Code sessions himself without automated team coordination.